# Questions and answers: checking an imported federation issuer

**How does an existing issuer come under Terraform?**
The Anthropic Terraform provider (public beta) represents a registered external OIDC identity provider as an `anthropic_federation_issuer` resource. Import works from the issuer's ID:

```shell
terraform import anthropic_federation_issuer.example_federation_issuer '<federation_issuer_id>'
```

**Which attribute shows that the issuer is archived?**
The read-only `archived_at` does. If it holds a value, token exchange is rejected by all rules referencing that issuer. The actor responsible appears in `archived_by_actor_id` as a tagged ID with a `user_` or `svac_` prefix.

**How can the health of key fetching be seen?**
Anthropic polls the issuer's JSON Web Key Set (JWKS), and the read-only `poll_status` has three fields about it. `last_fetched_at` is the completion time of the last successful fetch. `consecutive_failures` is the number of consecutive failed fetches since that success. `next_poll_at` is the time of the next scheduled fetch, and it is null if polling is paused.

**What does a value in `jwks_polling_disabled_at` mean?**
Repeated fetch failures led Anthropic's JWKS poller to pause polling for this issuer. After the upstream JWKS endpoint is fixed, a POST to the issuer update endpoint with `jwks_polling_disabled: false` turns polling back on.

**Can an OAuth caller always send that update?**
It cannot when the issuer backs a rule whose scope is anything other than `workspace:developer` or `workspace:inference`. That case calls for a Console session.